**Questions and answers: how sessions can break after redeploying an older release**

These answers concern self-hosted Claude Managed Agents when you go back from 0.20.0 to the release that you ran before. The agent and session changes have to happen while 0.20.0 is still running.

**Why might an agent be unable to start sessions?**
One cause is a session advisor. The old release can't start sessions for an agent that has one, so remove it from every such agent. Another cause is the `multiagent_20261001` type.

**What happens to agents with `multiagent_20261001`?**
The old release refuses their sessions or drops their subagents. Switch the `multiagent` type to `coordinator`. An agent without subagents should have `multiagent` removed instead.

**Which sessions can end permanently?**
Two kinds depend on size. On 0.16.x or earlier, a Claude Haiku 4.5 session whose history exceeds 200,000 tokens ends permanently at its next turn, so finish any needed task in it before going back. On Kubernetes, the old chart's 4 GiB memory limit permanently ends a session that has a thread larger than 512 MiB.

**How do I avoid the memory problem?**
Before redeploying, copy your current limit into `server.resources.limits.memory` in the old server values file. That limit is `6Gi` if you never changed it.

**Can a session that uses async tools continue on the old release?**
Its turns can fail there. Let it finish on 0.20.0, and then archive it.

**Do scheduled deployments have to be removed?**
No, they can stay as they are. They won't run until the next upgrade.